Receiving `deployment.paused` from Claude Managed Agents webhooks (beta) has two possible causes. Either the pause was requested, or a scheduled run failed with an unrecoverable error, such as an archived subagent or an archived environment, and the deployment paused automatically. Recoverable failures, rate limits among them, do not pause a deployment. The opposite event, `deployment.unpaused`, means the deployment has resumed its schedule.